The Maintain stage of Anthropic's AI-native SDLC playbook has agents monitor live deployments, where the traditional software development lifecycle (SDLC) has humans watch production for bugs. Any breached control band is diagnosed and written back into the loop as a new intent.md. That file is the human-readable, machine-actionable artifact of the playbook's Plan stage, so a breach in production feeds the start of the process again.